The founder of a board game studio is angry about a lookalike product and wants to fire off a sweeping, aggressive letter tonight. He asks his counsel what harm a letter could possibly do.

The cease-desist skill in the ip-legal plugin of Anthropic's anthropics/claude-for-legal repository states the stakes. A cease-and-desist letter asserts a legal right and demands that someone stop doing something, and the skill ranks it among the most consequential letters an IP practice sends or receives. Sending one is a first step toward litigation. The recipient can file a declaratory judgment action in a forum of its choosing, and overbroad or bad-faith assertions can be used against the sender.

The receiving end carries weight too: according to the skill, getting such a letter "starts a clock and forces a decision."